**Q: How do I see which `ant` profile I'm on, and how do I get back to it after doing org admin work?**

List the profiles of Anthropic's `ant` CLI and look for the asterisk, which marks the active one:

```bash
ant profile list
```

Run this before signing in with the `org:admin` scope and remember the name, because `ant auth login --profile admin --admin` makes `admin` the active profile. When your Claude Console administration is complete, reactivate the earlier profile with `ant profile activate` and its name. If it was `default`:

```bash
ant profile activate default
```

Switching doesn't delete anything: the `admin` profile's credential remains on disk. Run `ant auth logout --profile admin` if you won't need it for your next admin session.